**`view_range` in the Claude text editor tool**

`view_range` is an optional parameter of the `view` command in the text editor tool (`str_replace_based_edit_tool`) of the Claude Messages API. It is an array of two integers: the start line and the end line to view. Line numbers are 1-indexed, so the first line of a file is 1. An end value of -1 means read to the end of the file. The parameter applies only when `path` is a file, not a directory. This `input` requests lines 16 through 22:

```json
{"command": "view", "path": "primes.py", "view_range": [16, 22]}
```